**Have Vanta's AI-generated fix instructions really won it customers, as I've heard, or are they just a side feature?**

Vanta's case study presents them as a competitive differentiator, and it quotes customers to support that. The Claude-powered remediation instructions tell customers how to fix compliance tests that fail. Customers have described them as "the bees knees". One reported, "Vanta's remediation instructions are significantly more intuitive, so it's a no-brainer to choose them as the market leader." Another tied the feature directly to a buying decision: "We selected Vanta over competitors because their generated remediation instructions are a huge timesaver and an invaluable tool for our team." These are statements by individual customers, quoted in Vanta's Claude case study.